**Minimal JSON for registering Okta as a federation issuer with Anthropic?**

Here is an example body for Claude API Workload Identity Federation, in which a workload exchanges an Okta JWT for a short-lived Anthropic token:

```json
{
  "name": "okta-prod",
  "issuer_url": "https://acme.okta.com/oauth2/aus1a2b3c4d5e6f7g8h9",
  "jwks": { "type": "discovery" }
}
```

Replace `issuer_url` with the URL of your own Okta custom authorization server. The pattern is `https://<your-domain>.okta.com/oauth2/<auth-server-id>`, so in the example `acme` is the domain part and `aus1a2b3c4d5e6f7g8h9` is the authorization server ID. With Okta's built-in default server, the path is `/oauth2/default`, which would give `https://acme.okta.com/oauth2/default`.